Planning the next revision of a climbing gym's route-setting assistant, the developer starts from a hunch about what needs rewriting. Then he checks real sessions. Claude opens the hold inventory before the wall diagrams, the reverse of what he expected, and it returns to the grading scale file again and again.

Revisions to an Agent Skill (main instructions in `SKILL.md`, with additional files read as needed) should follow observations like these rather than assumptions. An unexpected exploration path, where Claude reads files in an order the author didn't anticipate, might indicate that the structure is less intuitive than the author thought. Overreliance, where Claude repeatedly reads the same file, is a prompt to consider whether that content should be in the main `SKILL.md` instead.

He drops the hunch, reconsiders how the files are organised, weighs moving the grading scale into `SKILL.md`, and observes again afterwards.